**Checklist: five things to confirm before saving email settings on a self-hosted Managed Agents server**

Use this list when you add `mail` settings or `console.url` so that risk detection, the feature of self-hosted Claude Managed Agents that flags high-risk sessions, can send email. Each item names the server log message that a miss produces.

1. **One section per name.** Look for an existing section before you paste in a new one. Two sections with the same name in the settings file cause `a key is written twice`, and you fix it by merging them into one.
2. **Port.** Set `mail.port` to `587`. Choosing `465` gives `mail.port: 465 is a port for TLS from the first byte`.
3. **Credentials as a pair.** The username is the `mail.username` setting, and the password is the `CMA_MAIL__PASSWORD` environment variable. Set both or neither. A username alone gives `mail.username is set and the mail password is not`, which you clear by setting the variable or removing the username. A password alone gives `the CMA_MAIL__PASSWORD environment variable is set and mail.username is not`, which you clear by setting the username or removing the variable.
4. **Bare addresses.** Write an email address in the form `local@domain`, such as `alerts@example.com`. Adding a display name, as in `Alerts <alerts@example.com>`, gives `must be one plain email address`.
5. **Console address.** Give `console.url` only a scheme, host, and port, and make the scheme `https`. The value `http://agents.example.com` gives `console.url is not an https URL`, and `https://agents.example.com/console` gives `console.url carries a path`.

If the log shows one of these messages, correct the setting and restart the server.